**What `ant beta:sessions connect` sends on your behalf**

`ant beta:sessions connect` connects your terminal to a Claude Managed Agents (beta) session and lets you respond to confirmation requests interactively. A confirmation request arises when a tool call's `evaluated_permission` is `ask`, meaning it waits for approval. The command displays the waiting call. When you allow or deny it, the command sends the `user.tool_confirmation` event, so you do not have to build that event yourself.